**At startup I want to log the full Claude model list, and a health check should look up one specific model. Same call for both in C#?**

They are two calls on the Models API. In the Anthropic C# SDK, `client.Models.List()` returns a page of models, and you walk through the models by iterating the page's `Paginate()` method with `await foreach`. For the health check, where the ID is already known, `client.Models.Retrieve` fetches only that model.

```csharp
// startup log
var page = await client.Models.List();
await foreach (var m in page.Paginate()) { Console.WriteLine(m.ID); }

// health check
var one = await client.Models.Retrieve("claude-opus-5-6");
```

The property holding the model identifier is `ID`, with both letters capitalized.